**A 400 error after rebuilding history from a summary**

An application that uses the Claude API's threshold compaction beta may get a 400 error after placing recent turns behind a `compaction` block, the summary of older context. One possible cause is leftover thinking. Those reasoning blocks were generated with the complete conversation ahead of them, and now a summary stands in that position. On models with preserved thinking, such blocks fail the prefix check. Removing the thinking blocks from the reinserted assistant turn addresses this cause.